The tax manager at a group with three subsidiaries is being pressed to deliver his numbers early, and he wants to show colleagues why he has to wait. The dependency map in the close-management skill of Anthropic's finance plugin sorts month-end tasks into five levels, each depending on the previous one, and the upper three make his case.

Level 3 holds all balance sheet reconciliations (needing all journal entries posted), intercompany reconciliation (needing both sides posted), adjusting entries from reconciliations and the preliminary trial balance. Level 4 holds the tax provision, which needs pre-tax income finalized, plus the equity roll-forward, consolidation and eliminations, draft financial statements and preliminary flux (variance) analysis. Level 5 holds management review, final adjustments, hard close/period lock, the financial reporting package and forecast updates. His task depends on Level 3 completion, and management review in turn depends on his level.